**Q: My habit is to let Claude Code fix an issue, then switch to my git client for the commit and the pull request. Do I really need those as separate steps?**

You don't. Claude Code can go from an issue to an open pull request (PR) in a single request. Word it like this, replacing `[issue]` with the problem you want solved:

```
fix [issue], write a conventional commit, and open a PR with a summary
```

That one message covers the fix, a commit with a conventional message, and a PR that includes a summary. Permission prompts still gate the edits and shell commands Claude Code makes along the way. Claude can be confidently wrong, so review the diff before it's committed.